A translation service renewed many customers' tokens in one burst and got "too many requests" responses. The developer worries that those customers now have to be linked again.

They don't. In Linked billing (Claude Platform OAuth, beta), some refusals revoke nothing: a `429`, a `503` with a `retry-after` header and top-level `"type": "error"`, and any other `4xx` except `invalid_grant`. Anthropic's Python refresh sample puts the record on hold before sending, to block a second send. When the first request gets one of these refusals, it restores the original tokens, which lifts the hold, and raises `httpx2.HTTPStatusError`:

```python
if response.status_code != 200:
    # lost refreshes and invalid_grant were handled earlier
    save_tokens(connection_id, tokens)
    response.raise_for_status()
```

Waiting and resending after a `429` or `503` refusal is the caller's job. Wait at least as long as `retry-after` says, or back off if a `429` lacks that header. For other `4xx` errors, fix the cause first.